The slot count on the **Certificates** section header increments each time you add a CA certificate to an MCP tunnel, and a tunnel holds at most two active certificates at once. You find the section on the tunnel's detail page in the Claude Console. After you provide a certificate and click **Add certificate**, the certificate list also shows the new entry's fingerprint and expiry. MCP tunnels on Claude Platform are in research preview.